**Letting the API place the cache marker**

Dmitri, a backend engineer at a textbook publisher, wrote a helper that walks backward through every request to find the final piece that can be cached and tags it by hand. The helper needs fixing whenever the layout of the request changes, and he now needs the same tagging on the calls that measure request size.

Those calls go to the Claude API's `POST /v1/messages/count_tokens` endpoint, which counts the tokens in a Message without creating it. Its body accepts an optional top-level `cache_control` parameter, placed beside `messages` and `model`. The value is a CacheControlEphemeral or null. Top-level cache control automatically applies a cache_control marker to the last cacheable block in the request, which is the spot Dmitri's helper was searching for. He sets the parameter once at the top level and removes the search code.